Workload Identity Federation is the way to authenticate to the Claude API for code that runs in CI (continuous integration) or on a server that has an identity provider. It takes the place of signing in with the `ant` CLI, the Claude Platform command-line tool. That CLI sign-in is the recommended option for local development. A developer might therefore sign in with `ant` on a laptop while writing a script, then set up Workload Identity Federation for the CI job that runs it.